A car wash chain's support bot closes a chat the moment Claude's first reply arrives. Customers who ask whether rain will spoil a wash get their chat closed with no answer, because Claude had only asked for a forecast lookup.

The `stop_reason` field of each Claude Messages API response tells the bot whether the conversation step is finished. A value of `tool_use` means Claude has requested a tool and stopped, so the reply is not final. The bot has to run the tool and send another request that carries the result. A value of `end_turn` ends the loop, and only then is the answer ready to show.

```json
{ "role": "assistant", "stop_reason": "tool_use" }
```

This fragment calls for one more request. The Messages API has other stop reasons besides these two, so the bot shouldn't treat every value other than `tool_use` as `end_turn`.